Removing the tool prompt for a plugin's MCP server that Claude Code runs works in just one place in Claude Desktop on 3P: the Claude tab, while in Manual mode. The limits that apply to `permission` in `orgPluginSettings` apply as well. That is the scope of the `allow` value in `toolPolicy` on a `managedMcpServers` entry whose `transport` is `policy-only`, the entry type that sets a plugin server's tool policy without connecting to anything.